**Mail error 535 in self-hosted Managed Agents**

The number 535, in the message `the server answered 535`, directs the operator of a self-hosted Claude Managed Agents server to the mail credentials. Check the value of `mail.username` and the password, which is set in the `CMA_MAIL__PASSWORD` environment variable, and correct whichever is wrong. The message shows in the server log and in `check-mail`, and the fix needs a server restart.